Website Generator by B12 is a plugin offered in the Claude marketplace on claude.com. Its listing says that it builds a website or web app in minutes, and it names four kinds of work that it covers: generating the site, designing it, writing its code and creating its copy, meaning the written text that appears on the pages. The plugin is powered by B12, which gives hello@b12.io as its contact address.